# Troubleshooting: Claude Code refuses to delete a background session

**Applies to:** agent view in Claude Code (`claude agents`, research preview), the screen that lists background sessions. A session can work in a git worktree, and a delete can be refused because of that worktree.

## The refusal mentions unpushed commits

Claude Code v2.1.260 made this message name the worktree's branch and the number of unpushed commits. The same release made a second delete of the session discard the worktree together with those commits, so push anything you want to keep before deleting again.

Versions before v2.1.260 said only `worktree has commits that are not pushed anywhere` and refused every retry. The way out was to push the commits or remove the worktree by hand.

## Git or a `WorktreeRemove` hook couldn't remove the worktree

Read the message first. Since v2.1.268 it has named the cause, including how the hook ended and the start of its stderr. Older versions showed only git's error or `worktree could not be removed (WorktreeRemove hook failed)`, and wrote the hook's stderr to the debug log alone.

Version 2.1.268 also added a way past this refusal. Delete the session again from agent view, or run:

```bash
claude rm <id> --force-remove-worktree <worktree-id>
```

As released in v2.1.268, the directory was removed only when all of these held:

- It was a linked worktree under the repository's `.claude/worktrees/`.
- It had no uncommitted changes to tracked files.
- It contained no nested repository.
- No other session's record named it.

Version 2.1.274 later stopped a checked-out submodule from blocking the offer when Claude Code verifies that it has no uncommitted changes to tracked files. Before v2.1.268, deleting again met the same refusal.